An engineer building a help bot for a sprawling docs site keeps cutting pages into small pieces, and the answers miss connections between them. Mintlify, a developer documentation platform, weighed the same issue when selecting a model. According to Anthropic's Mintlify case study, the extended 200k context window of Claude Opus 4.5 proved essential. A context window is the amount of material a model can take in at once. It mattered because documentation sites often span hundreds of pages covering APIs, SDKs, tutorials and reference materials. Mintlify could process entire documentation codebases in a single request, rather than chunking the content and losing context. The case study said this let Mintlify's AI assistant give more accurate, contextually relevant answers.